Owen bought 15 seats on a self-serve Claude Team plan and assumes that the sixteenth person to click his shared joining URL will be stopped. That assumption is wrong for his plan. The URL is an invite link, and the seat limit that holds link joiners back for admin approval is defined per plan type.

On self-serve Team plans, the limit is the maximum number of seats the plan allows, not the number purchased. Owen's sixteenth joiner therefore triggers an automatic seat purchase charged to the organization, provided the plan maximum hasn't been reached. On sales-assisted plans and plans purchased through AWS Marketplace, the limit is the number of seats purchased, so the cap would work the way Owen imagined. Self-serve Enterprise plans have no seat limit once the plan is purchased.